After years of writing every feature himself, a mobile developer named Tomasz has started giving tasks to AI helpers. Two at a time is manageable. He wonders how anyone keeps track of ten or more without losing the thread.

That question is a stated topic of "Scaling development with remote agents: Best practices and deep dive with Augment Code," an on-demand webinar from Augment Code and Anthropic. It sets out to teach developers how to evolve from individual contributor to supervisor of AI engineering teams, managing dozens of agents running in the cloud. These cloud-hosted agents are the "remote agents" of the title. The item closest to Tomasz's problem is listed as "Mastering the supervisor experience," which covers best practices for managing 10+ AI agents simultaneously.